**Q: I want to log the ID of each request my Python app makes to Claude, including streamed ones. What does the SDK offer, and since when?**

The Anthropic Python SDK improved access to the request ID in three releases. Version 0.31.0 (2024-07-10) made the request-id header more accessible. Version 0.40.0 (2024-11-28) added a `._request_id` property to object responses, so the ID can be read from the returned object:

```python
print(response._request_id)
```

Here `response` is an object response returned by the client. Version 0.44.0 (2025-01-21) added a `request_id` getter for streaming. To have both the property on objects and the streaming getter, use 0.44.0 or later.